**Q: What's the page-by-page layout of a report from the client-report skill in anthropics/financial-services?**

Anthropic's client-report skill, part of the meeting-prep-agent plugin, defines a report structure with nine parts:

1. Cover page (client name, period, firm logo)
2. Executive summary (1 page)
3. Performance summary (1-2 pages)
4. Allocation overview with charts (1 page)
5. Holdings detail (1-2 pages)
6. Market commentary (1 page)
7. Activity summary (1 page)
8. Planning notes (1 page)
9. Disclosures and disclaimers (1 page)

Only the performance summary and the holdings detail are given a range of 1-2 pages. The skill specifies 8-12 pages for the PDF version of the report.